**Q: What exactly happens to files on a rewind? Some of mine weren't restored.**

When a Claude Agent SDK app rewinds to a file checkpoint, Claude Code does two things: it deletes the files it created, and it returns the files it modified to the content they had at that checkpoint. Certain files are skipped, such as:

- symlinks
- hard links
- files whose parent directory now resolves to another location
- files whose backup Claude Code can't read safely

Check the `skippedLinks` field of `RewindFilesResult`, which counts skips of these kinds. This skipping requires Claude Code v2.1.216 or later. A file can also stay unrestored because it was never tracked, as with subagent edits or a file that only a Bash command changed.